`stop_reason: "refusal"` on a Claude API response marks a declined request, and since June 2, 2026 it also affects billing. When a request returns this stop reason and Claude has generated no output, the request is not billed. The condition is that no output was generated. Claude Fable 5 follows the rule as well: a request it refuses before any output is generated carries no charge.